Five different modules contribute pieces to each request that a ski-resort guest assistant sends to Claude. Somewhere among them a piece has begun to vary, because the long resort guide is written afresh on each call and never reused. Nobody knows which module to blame, and the team has started commenting them out one at a time.

Cache diagnostics on the Claude API shortens that hunt. Prompt caching reuses a stored prompt prefix only when it matches exactly, and with cache diagnostics the API itself compares consecutive requests and reports the part of the prompt where they diverged. It automatically handles many of the manual troubleshooting steps, a list that includes confirming that cached sections are identical, that `cache_control` markers have not moved, and that `tool_choice` is consistent. The report points the team to the part of the prompt that changed.